# Questions about invalid values in Claude Code managed settings

Managed settings are the policy an organization deploys to each developer's machine. These answers cover keys that are present but hold an invalid value.

**Why does an HTTP hook still run when `allowedHttpHookUrls` is broken?**
Claude Code v2.1.267 or later empties only the managed list. The key merges across settings files, so a URL listed in user, project, or local settings still lets the hook run. `httpHookAllowedEnvVars` works alike: a header variable is interpolated only if another settings file names it. When just one entry in either key is invalid, that entry is stripped and the rest are enforced. Versions before v2.1.267 drop the whole key over an invalid value or entry.

**Why did messages from other sessions stop arriving?**
An invalid `crossSessionInbound` is read as `refuse`, its most restrictive value. Inbound cross-session messages are refused until the value is fixed, and Claude Code shows the developer a warning.

**What does a bad `gatewayInternalNetworks` value affect?**
If it comes from the highest managed source on the machine, `/login` turns down new cloud gateway sign-ins on that machine until the value is corrected.

**Does one mistake in `sandbox` remove the whole block?**
No. From Claude Code v2.1.283, each field is validated separately. Before that version, an invalid value outside `credentials` causes every `sandbox` field except `credentials` to be dropped.

**What happens to a bad entry in `sandbox.credentials`?**
It depends on whether the entry is recoverable. Claude Code degrades a recoverable one to `mode: "deny"` and warns about it, and it strips an unrecoverable one. The valid entries beside it continue to be enforced.